Syracuse University shortened the data preparation stage of its AI projects as it gained experience with Claude. Anthropic's case study reported that preparation took three months for the first implementation and six weeks for the second. The case study also recorded a quick start for Claude Code at the university: non-technical staff had adopted it within one week of the pilot launch.